**Q: I'm setting up my first MCP server in TypeScript. What should go in `tsconfig.json`?**

The mcp-builder skill in the anthropics/skills repository has a Node/TypeScript guide for building Model Context Protocol (MCP) servers with v2 of the MCP TypeScript SDK (`skills/mcp-builder/reference/node_mcp_server_v2.md`). It recommends the configuration below. The compiler targets ES2022, uses `Node16` for both `module` and `moduleResolution`, reads everything under `./src`, and writes the build to `./dist`. Strict checking is on, as are `declaration` and `sourceMap`.

```json
{
  "compilerOptions": {
    "target": "ES2022",
    "module": "Node16",
    "moduleResolution": "Node16",
    "lib": ["ES2022"],
    "outDir": "./dist",
    "rootDir": "./src",
    "strict": true,
    "esModuleInterop": true,
    "skipLibCheck": true,
    "forceConsistentCasingInFileNames": true,
    "declaration": true,
    "sourceMap": true
  },
  "include": ["src/**/*"]
}
```